**Q:** Checking my understanding of the Zoom Video SDK for Windows: when the other person ends their screen share, my app is supposed to unsubscribe from it explicitly. Correct?

**A:** Correct. The singleton hierarchy guide in the Zoom plugin of Anthropic's knowledge-work-plugins repository unsubscribes when the share status becomes `ZoomVideoSDKShareStatus_Stop`. Inside the `onUserShareStatusChanged` callback, get the canvas from `pShareAction->getShareCanvas()`, where `pShareAction` is the `IZoomVideoSDKShareAction` for that share stream, and call `unSubscribeWithView(shareHwnd)` on it. Here `shareHwnd` is the window handle that was used to subscribe.

```cpp
else if (status == ZoomVideoSDKShareStatus_Stop) {
    // Unsubscribe when share stops
    IZoomVideoSDKCanvas* shareCanvas = pShareAction->getShareCanvas();
    if (shareCanvas) {
        shareCanvas->unSubscribeWithView(shareHwnd);
    }
}
```

Note the capital S in `unSubscribeWithView`.